Yusuf maintains a checkout service and refuses to let an AI tool touch production code. His colleague Beth uses Claude Code every day and wants an honest answer to his objection.

Anthropic's Claude Code champion kit starts by agreeing with Yusuf: no change should land unread. The feature that fits is plan mode. Pressing Shift+Tab in Claude Code cycles into it, and Claude then proposes exactly what it intends to change, modifying nothing until the user approves. Combined with normal diff review, plan mode means that nothing is applied unless the engineer has inspected it, which is the same standard as any pull request. Beth's most useful evidence is a demonstration, so she opens a real file with Yusuf watching and runs a request in plan mode.